`header` is the usage tag (beta) field in Claude Desktop on 3P that lets you see cost by tag at your gateway or model provider. It needs Claude Desktop 19.28495.1 or later. With it set, each model request of a tagged chat, task, or Code session carries the value, for example `X-Client: Acme`, with or without a collector. A Code session that a launcher starts doesn't send it. The value is whatever the user chose, so don't grant access by it, and don't name a header that carries a credential, such as `Authorization`.

```json
{"name": "client", "header": "X-Client"}
```